`cache_control` markers are what Claude Code attaches to requests to mark content for prompt caching. When requests pass through an LLM gateway, a custom `ANTHROPIC_BASE_URL`, or a cloud provider base-URL override such as `ANTHROPIC_BEDROCK_BASE_URL`, the gateway's handling of those markers decides what stays cached. If it forwards them unchanged, the conversation and the system context block that Claude Code appends mid-conversation cache just as they would at the provider's own endpoint.